**Q: When does the oncall plugin post charts, and what if images won't display?**

A: claude-tag-oncall, the oncall plugin for @Claude Tag in Slack, tells Claude to chart liberally when a trend over time or a comparison across several things carries the point. Its examples are error rate across the incident window, pages per day across the rotation, and latency by region. Each chart has to show something important and relevant to the investigation and is never decoration. Claude renders it with the built-in `dataviz` skill and posts the image with a one-line caption giving the window, source and takeaway. Incident timelines mark onset, change and mitigation. Where images can't render, Claude uses a compact table instead.